**Is streaming still beta outside Anthropic's own API?**

*Our architecture review notes list Claude streaming as experimental on third-party clouds. We're weighing Microsoft Foundry, Google Cloud and AWS. Are the notes right?*

They are mistaken. Streaming messages has stable status on all of these:

- Claude API
- Claude Platform on AWS
- Amazon Bedrock
- Amazon Bedrock's `bedrock-runtime` endpoint
- Claude Models on Google Cloud (Anthropic managed)
- Claude Models on Google Cloud (Google managed)
- Microsoft Foundry

One exception on format belongs in your review. Although streaming is stable on `bedrock-runtime`, that endpoint does not stream plain server-sent events (SSE), so a client written to read raw SSE shouldn't assume the same format there.